**Lab notebook: first day of a cost search on a Claude support app**

*Morning.* The goal is a cheaper configuration of our Claude API app at equal or better eval quality. The draft for round 1 lowered the effort setting and rewrote the system prompt in the same arm (an arm is one configuration under test). Split it. Each round moves exactly one lever and keeps a frozen arm; with two levers moving, neither a win nor a regression could be attributed. Effort goes first and the prompt waits.

*Before the run.* Read through the harness. The results table filled its model column from our configuration file, which records only what we asked for. Changed it to log the model id returned in the API response, so that serving identity is verified before we believe any arm.

*Midday.* Found a scoring option that retries a failed case and marks it passed if either attempt passes. Disabled it. No arm is trusted with that kind of auto-retry scoring active.

*Afternoon.* A trial pass produced a cost total, but some cases had no usage fields attached. Discarded the total, because a result without these wiring receipts is not evidence. Moved the eval to a surface that reports usage and added a check that the fields are present for every case.

*End of day.* Round 1 is cleared to run with four conditions met: effort is the only lever that moves, the model id comes from the response, usage is confirmed per case, and either-attempt scoring is off.